**Q: Several of my skills in a Claude for Financial Advisors fork repeat the same paragraph. Is there a way to write it once and share it?**

Use a partial. In Anthropic's Claude for Financial Advisors plugin, partials are passages that several skills share, and they live in the `partials/` directory. Each one is attached at the place where a `SKILL.md` names it, using this form:

```
@${CLAUDE_PLUGIN_ROOT}/partials/<path>
```

Partials are attached when the skill loads, which sets them apart from the files in `providers/`. If the repeated passage describes one provider's behaviour, it belongs in `providers/<provider>/<job>.md` instead, since skills state connector behaviour only in generic terms.